**Our storage layer maps Claude's responses onto our own schema: unknown block types are skipped and neighboring blocks get joined. The text survives, so that's lossless enough, isn't it?**

It isn't, on a Claude model with preserved thinking such as Claude Mythos 5.2 or Claude Sonnet 5.5. There, changing an earlier message can make the thinking after it invalid, and the request then fails the prefix check and can get a 400 error.

A serializer changes an assistant turn when it drops block types it doesn't know, reorders blocks, merges them or splits them. Any of these four alters what came before every later block in the conversation, even when the words read the same. Send the Claude API each response's whole `content` array, in its original order. A turn containing a `fallback` block has a separate rule.